# How to Check a Zoom Team Chat Webhook Endpoint

These steps follow the Team Chat troubleshooting guide in the Zoom plugin for Claude, from Anthropic's knowledge-work-plugins repository. A webhook is the request that Zoom sends to a bot's server when an event occurs.

**1. Test with POST, not a browser.** Opening the endpoint in a browser shows "Cannot GET /webhook". The guide calls this normal: browsers issue GET requests, and webhooks accept only POST.

```bash
WEBHOOK_BASE_URL="http://YOUR_DEV_HOST:4000"

curl -X POST "$WEBHOOK_BASE_URL/webhook" \
  -H "Content-Type: application/json" \
  -d '{"event":"test"}'
```

**2. Answer URL validation in the right format.** The reply must be a JSON object holding `plainToken` and `encryptedToken`, the latter an HMAC-SHA256 hash. A reply of `{ "success": true }` fails validation.

**3. Match the Secret Token.** "Invalid webhook signature" means your token differs from Zoom's. Compare `ZOOM_VERIFICATION_TOKEN` in `.env` with the Secret Token under Zoom Marketplace → Features → Team Chat Subscriptions, and look for extra spaces or characters. Zoom's signature can be logged from the `x-zm-signature` header.

**4. If nothing arrives, run the checklist.** Confirm that ngrok is running (`ngrok http 4000`), that the Bot Endpoint URL in Zoom Marketplace equals the ngrok URL, that the server is up (`node server.js`), that the slash command is configured in Zoom Marketplace, and that the bot is installed in your account. Then type `/yourbot test` in Team Chat and watch the server logs for a webhook.

**5. If button clicks trigger no webhooks,** make sure the handler has an `interactive_message_actions` case, the Bot Endpoint URL is correct, the server returns status 200, and signature verification passes.